Before writing a parser, Hamid, a backend developer for a property management firm, wanted to know what kind of thing he would get back when fetching a saved note about a building. He had been guessing that it might be a key-value record or a chat message.

The Claude API's beta Retrieve a Memory endpoint, `GET /v1/memory_stores/{memory_store_id}/memories/{memory_id}`, returns a `BetaManagedAgentsMemory` object. That object represents a text document located at a path inside a memory store. In practice Hamid can think of it as a file: it has a `path` saying where it sits in the store and a `content` field holding its text.

His parser needs to allow for one exception. If the response uses `view=basic`, `content` is `null`. Retrieve operations default to `view=full`, so the text is present unless he requests `basic`.